**My SQL tool already works with ordinary tool use on the Claude API. How does its definition change so that Claude can call it from a script?**

It gains one field, `allowed_callers`, alongside `name`, `description` and `input_schema`:

```json
{
  "name": "query_database",
  "description": "Execute a SQL query against the sales database. Returns a list of rows as JSON objects.",
  "input_schema": {
    "type": "object",
    "properties": {
      "sql": {"type": "string", "description": "SQL query to execute"}
    },
    "required": ["sql"]
  },
  "allowed_callers": ["code_execution_20260120"]
}
```

This feature is programmatic tool calling, and the request must also list the code execution tool at version `code_execution_20260120` or later. Notice that the description states the output format, which helps a supported model such as Claude Opus 5.6 process the result in code. `allowed_callers` guides Claude but is not a security boundary, so your client should still be ready to handle a direct `tool_use` for this tool.